**Connectors missing on a host with an enterprise MCP file**

If claude.ai connectors and other servers delivered by Anthropic's control plane are absent from sessions in a Claude Code self-hosted environment (public beta, Team and Enterprise plans), look at the runner's `debug`-level logs. They hold the stderr of the session child, the Claude Code process, where a warning lists skipped servers. Claude Code skips delivered servers, with a few exceptions, and loads the managed ones when the host has the managed MCP file: `/etc/claude-code/managed-mcp.json` on Linux, or `/Library/Application Support/ClaudeCode/managed-mcp.json` on macOS.